Claude for Financial Advisors, an Anthropic offering, has Claude prepare a client review by pulling from four places at the advisory firm: the CRM (customer relationship management system), the custodian that holds client assets, portfolio reporting and meeting notes. How Claude does this is one of the topics listed for Anthropic's on-demand webinar "Inside Claude for Financial Advisors."